Once a Claude Managed Agents session (beta) is open, its set of attached resources can still change. A Ruby program may hand the session another uploaded file, check what is currently attached, and later detach something that is no longer needed. These three operations are named `add`, `list` and `delete`, and all of them are methods of `client.beta.sessions.resources`.

```ruby
resources = client.beta.sessions.resources

extra = resources.add(session.id, type: "file", file_id: file.id) # attach
current = resources.list(session.id)                              # list
resources.delete(extra.id, session_id: session.id)                # detach
```